**EFS, ZDR and Foundry: terms that change how a cloud account gets linked**

The usual way to link a cloud account to an Anthropic organization is to identify it in the Verification Portal, grant verification access in the cloud, and verify. The terms below signal that the usual way is wrong or has to wait.

**Enterprise Frontier Safeguards (EFS) on Amazon Bedrock.** The link starts from AWS, following the dedicated EFS procedure for Bedrock. The standard portal steps do not apply.

**EFS offered to customers.** Keep your internal organization away from the portal for now. Opening the portal from it can block the link to the organization that serves your customers, and so can switching to it inside the portal. The restriction lasts until the two organizations are linked.

**Zero data retention (ZDR) on Amazon Bedrock.** This link also starts from AWS. ZDR for end customers has a setup procedure of its own. For ZDR that covers your company's own use, ask the Anthropic account team how to begin.

**Existing ZDR or data retention exemption.** If the cloud account has either one already, talk to the account team before linking it.

**ZDR offered to end customers.** Speak with the account team first here too, and have a plan for separating eligible traffic before any account is linked.

**Customer-facing product on Claude in Microsoft Foundry.** When your own customers reach Claude through your product on Foundry, the Azure subscription is not yours to link in the portal. The account team links your Foundry organization in its place.